A user working in Claude Code who wants to watch deploys as they happen can see each one on a card, and that card comes with the Nimbus Land plugin from the Claude marketplace. The card is listed for Claude Code specifically. Alongside it, the plugin's listing names the Nimbus Land connector and a skill whose role is to instruct Claude in using the connector when it deploys a user's artifact, page or project.